Kofi is building a gardening assistant with two custom tools. One searches the web for planting advice. The other recalls notes that the gardener saved earlier and never reaches outside the app. He wants clients to be able to tell the two kinds apart.

The `openWorldHint` field of `ToolAnnotations` in the Python Agent SDK expresses that difference. `ToolAnnotations` holds behavioral hints and goes into the `annotations` argument of `tool()`. A value of `True` means the tool interacts with external entities, as web search does. A value of `False` means the tool's domain is closed, as with a memory tool.

```python
from claude_agent_sdk import ToolAnnotations

search_hints = ToolAnnotations(openWorldHint=True)
notes_hints = ToolAnnotations(openWorldHint=False)
```

The default is `True`, so the notes tool is the one that needs an explicit setting. Like the other hints, this one isn't something clients should rely on for security decisions.